An instructor at a coding bootcamp is preparing a slide on automating repetitive work. He wants one short, published example of telling Claude Code when a job counts as finished, plus the wording students would see before and after it succeeds.

The Claude changelog entry for Claude Code's `/goal` command includes an illustration that supplies both. It shows a Claude Code terminal with this line:

```
/goal the tests pass
```

In the illustration, the goal is first marked as not yet met and then as "Goal achieved". That sequence matches how the command works. The words after `/goal` are the completion condition, and Claude keeps looping across turns until the condition is true.

For his slide, the instructor can show the command first, then the not-yet-met state, and finally "Goal achieved".